The canva-creator skill, from Anthropic's small-business plugin, sends one POST to the HubSpot Social API for each calendar row whose path is `Canva (social)`. Five fields are set:

- `channel`: the calendar channel mapped to a HubSpot account ID
- `scheduledAt`: an ISO 8601 datetime, confirmed to be in the future before the call
- `content.body`: the approved caption
- `attachments`: the permanent Canva export PNG URL
- `status`: `SCHEDULED`